**I'm building a report from the Compliance API and want to separate brand-new library submissions from updates to things we already published. How can I tell them apart?**

Check `updates_published_plugin_id` on the `org_library_submission_created` activity, which `GET /v1/compliance/activities` returns when a member submits a skill or plugin to the organization library. When the submission proposes to update an entry that is already in the library, this field names that existing entry. For a new entry it is unset. The field is typed as an optional string or null, so treat both a missing key and a null as "new entry". Don't confuse it with `source_plugin_id`, which refers to the member's own skill or plugin and not to the library entry.